A high school teacher uses a lesson-planning plugin in chat on claude.ai. Most days she describes what she needs and Claude loads the plugin's skill, a set of instructions it follows, because the task matches. Today she wants the quiz skill specifically and would rather not depend on her wording.

Chat in claude.ai and the Claude desktop app lets her choose a skill by hand:

1. She types `/` in the message box. The menu lists her skills, each with the name of the plugin it came from.
2. To narrow a long list, she types the plugin's name, or the form `plugin-name:skill-name`.
3. She selects the skill.

Both routes remain open: describing the task lets Claude match a skill, and the `/` menu lets her pick.